# How to keep data across restarts on a self-hosted Claude Managed Agents server

By default, a self-hosted Claude Managed Agents server holds its data in memory, and a restart erases it. To store data in PostgreSQL instead, work through these settings.

1. **Choose the backend.** Set `store.backend` (`CMA_STORE__BACKEND`) to `postgres`. The remaining database settings, which cover connection strings, pooling, polling, and encryption, apply only with this value.

2. **Provide the connection string.** `store.database_url` (`CMA_STORE__DATABASE_URL`) has no default, and `postgres` requires it.

3. **Supply the server API key.** Set `CMA_SERVER__API_KEY`, the variable for `server.api_key`. Automatic generation of a key happens with the `memory` backend. With `postgres`, the key is mandatory, except when `auth.refuse_server_api_key` is `true`.

4. **Confirm the encryption key.** Stored credentials are encrypted in the database with `store.credentials_encryption_key`, which is 32 random bytes encoded in base64. It can come only from the environment, as `CMA_STORE__CREDENTIALS_ENCRYPTION_KEY`. Both the Docker Compose install and the Kubernetes install set it for you. If it is missing, startup fails unless `store.allow_unencrypted_credentials` is `true`.

5. **Review the pool size.** One server's pool opens at most `store.pool_max_conns` database connections. You get `24` if you leave it alone, and you cannot go below `4`.

The backend and pool settings look like this in the YAML settings file, with the pool lowered from its default:

```yaml
store:
  backend: postgres
  pool_max_conns: 12
```

On Docker Compose, apply a change to `compose.config.yaml` with `docker compose restart cma-server`. Then check that `docker compose ps cma-server` shows `healthy`, because the restart command succeeds even when the server can't start.